**We keep Agent Skill settings in a YAML config. Anything to watch for when I put a fixed version in there?**

Quote it. A Skill version ID is always a string, so wrap it in quotes in YAML or JSON even when it looks numeric. Take the value from the create-version response or from the List Skill Versions API. Once loaded, the pinned custom Skill should reach the Claude Messages API as a `container` value like this Python one:

```python
container = {
    "skills": [
        {
            "type": "custom",
            "skill_id": "skill_01AbCdEfGhIjKlMnOpQrStUv",
            "version": "skver_01AbCdEfGhIjKlMnOpQrStUv",
        }
    ]
}
```

The entry holds the `type`, the Skill's ID and the pinned version ID.